Two checks come before a support request when the Claude Console's **Compliance** page fails to load or lacks its **Compliance API** section for an organization on the Claude API. Is the user an admin, and is the organization free of a parent organization? With a yes to both, the account team or Anthropic support is the next contact. The cause might be eligibility for self-service Compliance API access, which covers Claude Enterprise organizations and only eligible standalone Claude Console organizations.